A property-listing site rewrites landlords' rough notes into tidy paragraphs. The job always ran with no reasoning step, and the developer wants the starting point that suits such code on Claude Sonnet 5.6, which doesn't allow thinking to be turned off.

She should start at `low` effort. Effort is the Messages API request parameter that controls how much Claude Sonnet 5.6 thinks. At `low`, the model thinks less and can skip thinking on simpler requests. It also checks its work less, so she reviews sample listings before launch. In the Python SDK:

```python
client.messages.create(
    model="claude-sonnet-5-6",
    max_tokens=20000,
    thinking={"type": "adaptive"},
    output_config={"effort": "low"},
    messages=[{"role": "user", "content": "..."}],
)
```

The `adaptive` type leaves the decision about when to think with the model, so `low` reduces thinking without guaranteeing that a given request skips it.